"A field guide to Claude Fable 5: Finding your unknowns," by Anthropic's Thariq Shihipar and dated July 6, 2026, closes on an argument about cost: "Every explainer, brainstorm, interview, prototype, and reference is a cheap way to find out what you didn't know before it gets expensive to fix." Shihipar follows it with a recommendation to start the next project by asking Claude to help find your unknowns, the gaps between what Claude is told and what the work really requires.